An unexplained saving in a Claude app's eval run is a confound that will not hold up in production, so a cost-reduction search rejects a cost win whose mechanism differs from the prediction. The reverse case is rejected too. When the predicted behavior change appears but cost merely ties the current configuration, the edit failed to bite. Each result fails one of the pre-registered adoption gates, mechanism in the first case and cost margin in the second.